`BetaBrowserLeftClickInput` carries `target` and `tab_id` into the `left_click` member of a custom driver for Claude's browser use tool (beta toolset in the Python and TypeScript SDKs). The member has no result to build: it is typed `None` in Python and `Promise<void>` in TypeScript, and the text that reaches Claude is "Clicked." Here `backend` is your own browser wrapper.

```python
def left_click(
    self, context: BetaToolsetCallContext, input: BetaBrowserLeftClickInput
) -> None:
    self.backend.click(input.target, input.tab_id)
```